A client service associate knows that a family's custodial accounts sync into the firm's BlackRock platform, so she expects Claude to find the family there by surname. A portfolio her advisor saved last quarter can be found, but the family itself can't.

The portfolio-rebalance-review skill in Anthropic's Claude for Financial Advisors plugin explains the difference. Portfolios and households saved in BlackRock Advisor Center, whether the advisor built them or an earlier session did, are readable over MCP, the connection Claude uses to reach the platform. Accounts synced from the custodian don't appear in those listings. The word "household" also means something different there: an Advisor Center household is a grouping of saved portfolios, not the client household the CRM knows. A saved portfolio can therefore be found by name, while a client household can't be resolved in Advisor Center.